**Q: A colleague told me she suddenly can't hook up Modal in Claude Science anymore. I'm curious whether an org setting changed. Is that logged anywhere I can query?**

It is logged in the Compliance API activity feed, `GET /v1/compliance/activities`. Check `ClaudeOrganizationSettingsUpdated` activities for an `updates` entry whose `type` is `claude_science_modal_enabled`. That type records a change to the setting that lets members connect Modal cloud compute in the standalone Claude Science desktop app.

```json
{
  "type": "claude_science_modal_enabled",
  "previous_value": true,
  "current_value": false
}
```

Both `previous_value` and `current_value` are boolean or null. If you find no such entry, also look for `claude_science_modal_workspace_allowlist_changed`, which records changes to the list of Modal workspace names that members can connect to.